**Same folder name, different owners**

A platform engineer, Rashid, is comparing two teams' tools in one Claude Code session. Both live in folders named `cli`, and each contains a skill directory called `verify` under `.claude/skills/`. No other `verify` skill exists among his enterprise, personal or project skills.

```bash
claude --add-dir ../a/cli --add-dir ../b/cli
```

Claude Code v2.1.309 or later normally prefixes a clashing skill from an added directory with that directory's folder name. When two added directories share a folder name, the prefix starts with the parent folder's name. The result for Rashid is:

| Skill location | Command |
| :- | :- |
| `../a/cli` | `/verify` |
| `../b/cli` | `/b/cli:verify` |

The directory added first has nothing to clash with, so its skill keeps the plain command. The second clashes with one added earlier, so Rashid runs it as `/b/cli:verify`.